The infrastructure engineer at a logistics startup is setting up Claude Code on a Linux server whose `ldd --version` output mentions `GLIBC`. The installation doesn't run, and she works out that the machine received the Claude Code build meant for musl, a different C library, although the system uses glibc.

Claude Code offers her two ways to get the right file. She can remove the installation and reinstall. She can also download the correct binary by hand, using the release manifest at this address, with the version she wants in place of `{VERSION}`:

```text
https://downloads.claude.ai/claude-code-releases/{VERSION}/manifest.json
```

She should also report the mix-up in a GitHub issue at github.com/anthropics/claude-code/issues and include the output of these two commands:

```bash
ldd --version
ls /lib/libc.musl*
```